**How to redeem a fallback credit token by hand (Anthropic Python SDK)**

Use this procedure when your own code retries a classifier-blocked Claude Fable 5 request on Claude Opus 4.8. It is for client-side fallback only. Requests that use the server-side `fallbacks` parameter get the same pricing with no token handling.

1. Read `fallback_credit_token` from `stop_details` on the blocked response. It holds a value only if the blocked request had a billable cached prefix; otherwise it is `null`, and there is nothing to redeem.
2. Add the beta header `anthropic-beta: fallback-credit-2026-06-01` to the Opus 4.8 request. In Python this goes in `betas`.
3. Send the token as the top-level `fallback_credit_token` parameter, through `extra_body` in Python.
4. Reuse exactly the same `system`, `messages` and `tools` that the blocked request had.
5. Send the retry within 5 minutes of the blocked request, from the same organization and workspace. Outside those limits, or on a model other than Opus 4.8, the token is not valid.

```python
def redeem_credit_after_block(blocked_response, messages, system=None, tools=None, max_tokens=1024):
    details = blocked_response.stop_details
    credit = getattr(details, "fallback_credit_token", None) if details else None

    kwargs = {"model": "claude-opus-4-8", "max_tokens": max_tokens, "messages": messages}
    if system is not None:
        kwargs["system"] = system
    if tools is not None:
        kwargs["tools"] = tools
    if credit is not None:
        kwargs["betas"] = ["fallback-credit-2026-06-01"]
        kwargs["extra_body"] = {"fallback_credit_token": credit}
    return client.beta.messages.create(**kwargs)
```

The function still retries on Opus 4.8 when there is no token; it just leaves out the header and the parameter. With a token, the prefix that was cached on the Fable 5 request is billed at the cache-read rate in place of a cache write. The switching cost is refunded, and the retry is priced as though the conversation had been running on Opus from the start.